A developer maintaining an internal code-review bot on Claude Platform wants a nightly script that reports whether anyone at Anthropic viewed the bot's data. She isn't sure what credential the script needs.

The data she wants comes from Access Transparency, which publishes each view as an `anthropic_access` event in the Compliance API Activity Feed. Reading it takes a key that can read that feed:

1. Set up the Compliance API, which must be on for the events to be readable.
2. Create a Compliance Access Key or an Admin API key that can read the Activity Feed.
3. Have the script read `anthropic_access` events from the Activity Feed.

Either key type works as long as it has that access. These steps don't apply to Claude Platform on AWS, where each request is signed with AWS credentials instead.